Race weekend is a month away, and a marathon organizer's results tool has passed its final rehearsal. It has Claude build finisher workbooks with Anthropic's ready-made Excel helper, and the developer wants nothing underneath it to shift before the event.

That helper is `xlsx`, a pre-built Agent Skill. Anthropic releases new versions of its Skills as updates are made, and a request that omits `version` or sends `"latest"` uses the newest one. For stability, specify an exact version. Anthropic Skill versions use a date format such as `20251013`, shown here with the Python SDK:

```python
response = client.messages.create(
    model="claude-opus-5-6",
    max_tokens=4096,
    container={
        "skills": [
            {"type": "anthropic", "skill_id": "xlsx", "version": "20251013"}
        ]
    },
    messages=[{"role": "user", "content": "Build the finisher workbook"}],
    tools=[{"type": "code_execution_20250825", "name": "code_execution"}],
)
```

The date to pin is that of the version the rehearsal tested, written as a quoted string.